**Python: list everywhere a Claude Tag Bundle is attached. Do I handle paging myself?**

Pass the Bundle's `capp_` ID to `bundles.targets.list`. A Bundle is a named set of access, and targets are its attachments to Slack channels and workspaces.

```python
import anthropic

client = anthropic.Anthropic()

targets = client.beta.organization.claude_tag.bundles.targets.list(
    "capp_011CZkZjLP1cWxj5EtMmdgbq"
)

for target in targets:
    print(f"{target.id}: {target.type}")
```

The underlying list is paginated: each response has a `data` array and a `next_page` field. With the Python SDK, looping over the result as shown fetches further pages automatically when they're needed. The Claude Tag API is in beta for Claude Enterprise organizations, and the call uses an Enterprise Admin API key in `ANTHROPIC_API_KEY`.